`inference_geo` gives the inference region of usage on the Claude API's beta endpoint `GET /v1/organizations/analytics/usage`. Its values are `global` and `us`, and it is null unless `inference_geo` is included in `group_by[]`. Grouped rows can also have a null `inference_geo` when the region is not set. Those rows are the ones matched by the filter `inference_geos[]=not_available`.